Trust in the process and in sources, minimal hallucination, and lawyers kept in the loop so they can verify and work at their speed: these were the foundations named for clear, structured model outputs that attorneys could review fast and fold into their work. The requirements were stated by Cecilia Ziniti, Co-founder and CEO of GC AI, a legal platform for in-house teams that runs on Claude.